To see how much usage remains on their plan, or which Meta and TikTok ad accounts are connected and active, users of the Adspirer Social Ads plugin for Claude run `/status`. Getting connected is a separate step: linking Meta Ads (Facebook and Instagram) and TikTok Ads to Adspirer, picking accounts and taking a first look at running activity is the job of `/setup`.